**Q: There seem to be three ways to control screen-reader mode in Claude Code: a flag, an environment variable, and a setting. Which one wins if they disagree?**

The command-line flag wins. For a single Claude Code session, the order from strongest to weakest is:

1. The `--ax-screen-reader` flag
2. The `CLAUDE_AX_SCREEN_READER` environment variable
3. The `axScreenReader` key in your settings

So the flag overrides the environment variable, and either of them overrides the saved setting. The flag and the variable are per-session overrides, while `axScreenReader` is the standing preference that you keep in user or managed settings. The key is unset by default, which leaves screen-reader mode, with its flat text and no decorative borders or animations, turned off.